A warehouse software team wrote long, careful explanations for the tools that their own server offers to Claude Code. Some of the explanations ran to several thousand characters, and the team learned that there was a length limit they were exceeding.

Claude Code caps MCP tool descriptions and MCP server instructions, the text an MCP server supplies about its tools and about itself, at 2,048 characters. Version 2.1.280 added an environment variable that changes this cap:

```
CLAUDE_CODE_MAX_MCP_DESCRIPTION_LENGTH
```

Its scope is the whole session. Setting it changes the limit for every MCP server in the session, so the team's new value governs their own server and every other connected MCP server alike. It covers both kinds of text, the tool descriptions and the server instructions.